Choosing between two versions of a Claude prompt becomes a matter of comparing numbers when each version has a measured score. The developer keeps whichever scores highest and can go on revising to look for something better still. This ability to measure prompt performance objectively is the main payoff of running a prompt evaluation workflow, the five-step cycle of drafting, building a dataset, running it through Claude, grading and revising.